# Code review: a Claude Code sandbox configuration

A developer wants fewer prompts from Claude Code's Bash sandbox, which limits where shell commands write and which hosts they contact. This is the proposed `~/.claude/settings.json`:

```json
{
  "sandbox": {
    "autoAllowBashIfSandboxed": true,
    "filesystem": { "allowWrite": ["~/bin"] },
    "network": { "allowedDomains": ["github.com", "example.com"] }
  }
}
```

**Auto-allow is half configured.** This mode, in which Claude Code approves most sandboxed Bash commands for you, needs both `sandbox.enabled` and `sandbox.autoAllowBashIfSandboxed` set to `true`. Under auto-allow, commands can change or delete files in writable folders without a prompt, and a script written there can later run outside the sandbox.

**`~/bin` is on this developer's `$PATH`.** A command could write a program there that later runs unsandboxed. Folders in `allowWrite` belong off `$PATH` and away from startup files such as `~/.bashrc`.

**`github.com` is too broad.** Anything a command reads can be sent to an allowed host. Also, `example.com` matches that host alone; the developer needs `www.example.com` too, which `*.example.com` covers.

**The host list is not exclusive yet.** By default the permission mode decides on unlisted hosts. Setting `strictAllowlist` to `true` refuses them with no prompt.

**The exported token is visible.** `sandbox.credentials` denies paths through `files` (`path` and `mode`) and variables through `envVars` (`name` and `mode`). Blocking Claude's Read tool as well takes a `Read` deny rule.

The revised file:

```json
{
  "sandbox": {
    "enabled": true,
    "autoAllowBashIfSandboxed": true,
    "filesystem": { "allowWrite": ["~/.cache/my-tool", "/tmp/build"] },
    "network": {
      "allowedDomains": ["example.com", "*.example.com"],
      "strictAllowlist": true
    },
    "credentials": {
      "files": [
        {"path": "~/.git-credentials", "mode": "deny"},
        {"path": "~/.kube", "mode": "deny"}
      ],
      "envVars": [{"name": "GITHUB_TOKEN", "mode": "deny"}]
    }
  }
}
```